Nadia starts her shift as a support engineer facing two piles: a Slack channel full of overnight monitoring posts, and a ticket that support has escalated. One skill in the claude-tag-oncall plugin, `incident-investigate`, takes both kinds of request in plain language. For the alert feed itself, she can ask "@Claude which of these alerts matter?", "@Claude did we miss anything overnight?" or "@Claude is this channel too noisy?". For customer-problem reports, the plugin's README gives examples such as "@Claude support escalated this ticket <link> — what went wrong?" and "@Claude customer X can't check out, can you take a look?". On a customer problem, the skill looks for the root cause in that customer's own failing case and drafts a reply and/or fix for a person to review and send.